A prioritized remediation plan and a timeline to compliance come from comparing requirements with the current state, according to the `compliance-tracking` skill in Anthropic's Operations plugin. The skill, published in the anthropics/knowledge-work-plugins repository, calls this component gap analysis and lists it last among its four components, after control inventory, audit calendar and evidence management.